# Comparing workload authorization grants across Claude Managed Agents deployments

Workload authorization grants, part of agent identity, let an agent in Claude Managed Agents call an MCP server that OAuth protects. They arrived in beta in two deployments on consecutive days, and the details differ.

| | Managed Agents on the Claude API | Self-hosted Managed Agents |
|---|---|---|
| Release date | December 8, 2026 | December 9, 2026 |
| Status at release | Beta | Beta |
| What it offered | An agent calls an OAuth-protected MCP server as itself | Your server gets an OAuth access token for each agent |
| What it removed | A secret for you to store | A token that you supply |

**If Anthropic's Claude API runs your agents,** access comes first. The December 8 launch required teams to request it at https://claude.com/form/workload-authorization-grants.

**If you host Managed Agents yourself,** your server obtains the per-agent token. With it, agents can call MCP servers that an authorization server protects.

Self-hosted operators received a second per-agent control on December 9, 2026: pausing. Suppose that an inventory agent, using its own token, begins making unwanted calls to a warehouse MCP server. A single pause request interrupts that agent's running sessions, and new work is refused until the agent is unpaused.

A pause is not a guaranteed full stop, because some work can continue during it. An operator who pauses the inventory agent should therefore check the warehouse system for further activity. Pausing was announced for self-hosted Claude Managed Agents only.